**I'm new to Claude Code and see both `/code-review` and `/code-review ultra`. Are they interchangeable, or is there a reason to pick one?**

Each examines code, but they fit different points in your workflow. Plain `/code-review` is best for quick feedback while you're still iterating on a change. It runs locally in your session.

`/code-review ultra` starts ultrareview, a research preview feature in which a fleet of reviewer agents works in a cloud sandbox. It is best for gaining confidence in a substantial change before you merge it.

Ultrareview needs a claude.ai sign-in and isn't available on Amazon Bedrock, Google Cloud's Agent Platform, or Microsoft Foundry, where `/code-review ultra` runs a local review instead.